**Questions and answers: downgrading a repository to read-only in a Claude Tag Bundle**

These answers concern Update Bundle Repositories in the Claude Tag API, a beta for Claude Enterprise organizations. A Bundle grants write access through `repositories` and read-only access through `read_only_repositories`.

*The Bundle has write access to `acme/api` and `acme/web`, and its read-only list is empty. How does `acme/web` become read-only?*

Put both lists in one request:

```json
{
  "repositories": ["acme/api"],
  "read_only_repositories": ["acme/web"]
}
```

*Why not send just the read-only list?*

With a single list in the request, a newly added entry isn't allowed to cover a repository that the Bundle holds in the other list. The rule applies to moves in either direction.

*What if write access comes from `acme/*`?*

That wildcard covers `acme/web`, and the read-only list can't name something that the write access list covers in the same request. Replace the wildcard with the individual repositories that should keep write access. Mixing the forms fails as well, because `acme/*` and `acme/api` can't share the write access list.

*If one entry is refused, is the move left half done?*

No. The API stores either the full request or none of it.

*Can a repository have both kinds of access?*

A person can set that up in claude.ai. Reads then show the repository only under write access. Removing it from the write access list alone makes it appear in the read-only list. To end both grants, send both lists and omit the repository from each.